**Subagents and dynamic workflows in Claude Code**

Subagents and dynamic workflows both do work outside the main Claude Code conversation. Subagents are workers that Claude spawns: Claude decides turn by turn what runs next, and each subagent returns a summary to the conversation that spawned it. A dynamic workflow is a script that Claude writes. The script decides what runs, it runs many subagents in the background, and it returns one result.